**Before and after: revising a case for a Claude API support agent**

The agent here runs on the Claude API, investigates checkout problems with tools, and can escalate to a human. An eval case is one prompt plus the criteria used to grade the result. The first draft read:

```
Checkout is failing. The log shows a timeout in the tax lookup step.
Find the cause, explain it, and format the report as a table.
```

The revision reads:

```
Customers say checkout hangs after they enter their address.
Find the cause.
```

**The hint is gone.** The draft quoted the log, so it tested whether the model could read a clue that it was handed. For cases that ask an agent to diagnose or fix something, supply the symptom a user would plausibly report and let the agent fetch log lines, failing test names and files itself.

**The formatting demand moved to its own case.** A case that needs retrieval, reasoning and formatting together shows 0 when any one of them breaks. A headline number can tolerate that. This team wants to know why variants differ, so it aims for one capability per case.

**A counterpart was added.** The set already had cases in which escalation is correct, and it now has cases in which the agent should not escalate. Without both directions, an agent that always escalates scores perfectly, and optimising against a one-sided eval gives one-sided behaviour. Search, refusals and tool use need the same pairing.

**The shape was checked.** In production this agent works across many steps, so the case runs that way too. A single-turn eval misses effects that only appear in long multi-turn or agentic settings, and the reverse also holds.